**Q: Everyone in the company has the same "Ask Your Org" project in the sidebar. Doesn't that mean they can all see what I've been searching for?**

No. Although Claude's enterprise search project is available across the organization on Team and Enterprise plans, your conversations inside it are private to you unless you choose to manually share them. This works the same way as your other conversations with Claude, so your search history isn't visible to coworkers just because they have the project too.

One qualification applies on Enterprise plans: there, conversations follow your organization's data retention policies, and that includes the ones you have in the search project.